Failed Claude API requests have their own output controls in the Anthropic CLI (`ant`). To filter an error response with a GJSON path, use `--transform-error`; to change how the error is rendered, use `--format-error`. They are the counterparts of `--transform` and `--format`. If the filtered value is a string and you want it unquoted, add `-r`, which covers this case only in `ant` 2.7.0 or later.

```
ant models list --transform-error '<GJSON path>' -r
```